A person may already know how recent a Claude model's training data is, such as July 2025 for Claude Haiku 4.5 or May 2026 for Claude Opus 5, and still want fuller information about the models. The place to look for that added detail is in the Claude Docs, on the page titled Models overview.